**How many companies per sector does the funding digest track?**

The target is 15–40 per sector. The funding-digest skill, in the S&P Global plugin of the anthropics/financial-services repository, sets that range to keep the company universe manageable, and it counts only companies that are both resolved and operating. Resolved means that S&P Global's identifier system matched the name, and operating refers to a `status` of "Operating". For a digest that spans several sectors, the skill says the total might reach 50–100+ companies.